Vault credentials and environment variable credentials are handled differently in self-hosted Claude Managed Agents. The server keeps vault credentials in a secret manager: AWS Secrets Manager, Google Cloud Secret Manager, HashiCorp Vault, or Azure Key Vault. Environment variable credentials let an agent's commands call a service while the sandbox holds nothing but a placeholder. The real value is put into the agent's requests by the egress gateway.